**Working with up to 200 Salesforce records per call**

Up to 200 records can be created, updated or deleted in a single Salesforce request, even when their `attributes.type` values differ. Creation uses `POST`, updates use `PATCH` and require an `Id` on every record, and deletion uses `DELETE`, all on `/composite/sobjects`. The placement of `allOrNone` varies: query string for `DELETE`, request body for the other two. Upserting as many as 200 records by external ID goes to `PATCH /composite/sobjects/{type}/{extField}`, while reading by comma-separated `ids` and `fields` goes to `GET /composite/sobjects/{type}`. The Salesforce plugin in Anthropic's claude-tag-plugins repository calls the `/composite/sobjects` write endpoints Collections.